**What does the GCP version of the `secret_store` block look like?**

*I've seen the AWS example, but we host Managed Agents on Google Cloud.*

For Google Cloud Secret Manager, a self-hosted Claude Managed Agents server needs a type, a project and a prefix in its settings file:

```yaml
secret_store:
  type: gcp_secret_manager
  project: my-project
  prefix: cma-server-prod--
```

Give `project` the project's ID, such as `my-project`. The project number is the wrong value here. `prefix` is the name prefix reserved for the server, and the secret of every new vault credential is written under it while the database keeps a reference. If you change `project` or `prefix` afterward, the server loses track of the secrets it wrote before, until you restore the earlier values.